**Three costs inside one call to a Claude API agent**

Each time an agent loop calls the Claude API, the wait before output begins, called time to first token (TTFT), is paid again. In a multi-turn agent the number of calls is therefore often the largest part of total latency. Three techniques work on this wait, and each acts on a different piece of it.

*How often the wait is paid.* Agent-loop efficiency reduces the number of model calls and arranges for calls to overlap.

*Reprocessing the prefix.* Prompt caching spares the model from reprocessing the unchanged start of the prompt. Even on a cache read, however, the client uploads the entire conversation, and the API handles all of it before the model starts.

*Uploading the history.* A message thread lets every call after a conversation's first send only its new messages. The gain appears in TTFT as the client sees it, from the second call onward. A task that consists of one call has nothing to leave out, and a wait measured on a task's opening call stays where it was.

Threads and caching are easy to confuse because both concern repeated content. A thread caches nothing, and the model goes on reading the full conversation on every call whether or not the client uploaded it this time. A thread is consequently an addition to caching. A fair comparison has caching enabled in the threaded version and in the unthreaded version, so that any difference belongs to the thread alone.